Marisol runs a small landscaping business and already keeps her accounts in QuickBooks Online. She spends part of each day working in Claude and wonders whether she could handle the books from there too, in the same conversation.

The answer is the Intuit QuickBooks plugin, which is listed in the Claude marketplace at claude.com/marketplace/plugins/quickbooks-labs. Its listing opens with the line "Do your QuickBooks Online bookkeeping in Claude." That matches her situation, since her records are in QuickBooks Online and Claude is where she wants to do the work. The listing goes on to name the tasks involved, among them categorizing transactions, reconciling accounts, running reports and sending invoices. Marisol can go to that marketplace address to find the plugin.